**`explanation` is keyed by metric id**

`explanation` is an optional key on a `results.jsonl` row, the per-case record of the `/claude-api hillclimb` loop for Claude-powered apps. It maps a metric id to the judge's reasoning and is meant for judge-kind metrics. It sits beside `grade` as a sibling, and the shared id links the two:

```json
"grade": {"pass": 1, "quality": 7.2, "verbosity": 3.0},
"explanation": {"quality": "Cites two sources; balanced."}
```

The text under `quality` explains the 7.2 score. `grade` does not have to be a dict, as a plain bool or number is also accepted.